**Test plan for a Python function that wraps Remove Slack Channel**

The function under test deletes a Slack channel's data from Claude Tag through the Claude Tag API, a beta available only to Claude Enterprise organizations. It expects the Enterprise Admin API key in `ANTHROPIC_API_KEY`.

```python
import anthropic

def remove_channel(channel_id):
    client = anthropic.Anthropic()
    deleted = client.beta.organization.claude_tag.slack_channels.delete(channel_id)
    print(deleted.slack_channel_id)
```

A removal cannot be undone, so live runs belong on disposable channels only.

**Case 1, success.** With Claude turned off in the channel, `remove_channel("slch_011CZkZmRt4vNq8sHbYw2KdX")` prints that same ID. The underlying response has three fields:

```json
{
  "type": "slack_channel_deleted",
  "slack_channel_id": "slch_011CZkZmRt4vNq8sHbYw2KdX",
  "id": "slch_011CZkZmRt4vNq8sHbYw2KdX"
}
```

**Case 2, reuse of the ID.** Any later request carrying the removed channel's ID returns `404`.

**Case 3, timing.** Assert immediately only that the channel's settings and Bundle attachments are gone. Sessions, memory, routines and artifacts are deleted in the background, so an assertion made right after the response may run before that work finishes. The Bundles themselves, with their contents, must still exist.

**Case 4, Claude still on.** The API usually refuses this removal. The test should not treat refusal as certain: under a restricted compliance configuration, such as zero data retention, the removal works while Claude is on.

**Case 5, error messages.** On a `400`, the function's caller should be pointed to the channel removal rules, part of the Claude Tag channel and workspace rules. Every other failure should point to Claude Tag API troubleshooting.